**Q: I've had an agent help me with a fix for one of the MCP SDKs. What should I put together before submitting?**

The Model Context Protocol (MCP) AI Contribution Policy lists five things an AI-assisted contribution should include:

1. **Clear disclosure:** state that you used AI and to what degree.
2. **Human understanding:** you personally know what the changes do.
3. **Clear rationale:** you can explain why the change is needed and how it fits the goals of Model Context Protocol.
4. **Concrete evidence:** where applicable, add test cases, scenarios or examples that show the improvement.
5. **Your own analysis:** describe in your own words what you tested and what you remain unsure about.

Check your submission against all five before opening it.